The Messages API accepts `search_result` blocks, which let Claude cite content you provide, on every platform where the feature is listed:

- Claude API
- Claude Platform on AWS
- Amazon Bedrock
- Amazon Bedrock (bedrock-runtime)
- Microsoft Foundry
- Claude Models on Google Cloud (Anthropic managed)
- Claude Models on Google Cloud (Google managed)

All models are covered on each of the seven. Managed Agents is listed on only three of them.